`token_wo_version` is a Number argument in the `auth.static_bearer` block of the `anthropic_beta_vault_credential` resource, part of the Anthropic Terraform provider. It accompanies `token_wo`, the write-only bearer token, which Terraform never stores and therefore cannot compare for changes. Any number works as a starting value. Change it whenever `token_wo` changes, and the configured token is then sent to the API in place. The version number itself is not sent to the API.

```terraform
static_bearer = {
  token_wo         = "bearer_exampletoken"
  token_wo_version = 1
}
```